# Glossary: credentials in Claude Managed Agents

A session is one run of a Claude Managed Agent. The terms below cover the secrets that a session may need, which are collected at session setup, once the agent config is settled.

**Vault.** The store for a session's MCP and API key credentials. An existing vault can be used, or a new one can be made with `vaults.create()`.

**Write-only.** The property of every credential in a vault: its value can be written but not read back.

**MCP credential.** The credential for one MCP server that the agent declares. Call `vaults.credentials.create()` once for each such server. The platform pairs a credential with its server by URL, and MCP credentials refresh automatically.

**`environment_variable` credential.** The form used for an API key that the job itself calls for. Code in the sandbox sees only a placeholder. The real key is substituted at egress, the point where a request leaves the sandbox.

**`authorization_token`.** The credential for a `github_repository` mount. Each mounted repo takes its own.

## Counting credentials for one job

Suppose an agent mounts two repositories, declares the Linear and Slack MCP servers, and calls a weather service that requires an API key.

| Need | Credential | How many |
|---|---|---|
| Linear and Slack MCP servers | MCP credentials via `vaults.credentials.create()` | 2 |
| Weather service key | `environment_variable` credential | 1 |
| Two repo mounts | `authorization_token` | one per mount |

A script in that sandbox that prints the weather key's variable displays the placeholder, while its outbound requests carry the real key.